**Choosing `updated_at.gte` for a remote session poll**

`updated_at.gte` sets where an `order_by=updated_at` poll of Claude Compliance API remote sessions (Claude Enterprise) begins. Set it to about 2 hours before your last completed run started, so record each run's start time. A run counts as complete when `next_page` is `null` and its transcripts are fetched, and the initial default-order listing is a run too. The newest `updated_at` you received is the wrong value: that field can trail activity, by 1 hour or more in a long turn, and times can be stored out of order.